**Denylist syntax for an `mcp_toolset`?**

Leave out `default_config` and set `enabled: false` on each tool you want off. In Claude Managed Agents (beta), all tools exposed by an MCP (Model Context Protocol) server start enabled, so only the named ones are disabled:

```json
{
  "type": "mcp_toolset",
  "mcp_server_name": "github",
  "configs": [{ "name": "delete_repository", "enabled": false }]
}
```

This entry turns off `delete_repository` and keeps the other tools of the `github` server enabled. Use the bare tool name that the server reports. If you'd like tools added later by the server operator to stay off until reviewed, use the reverse pattern: set `default_config.enabled` to `false` and enable tools by name.